`plan-zoom-integration`, a skill in the partner-built Zoom plugin in Anthropic's knowledge-work-plugins repository, documents its usage in slash form:

```text
/plan-zoom-integration $ARGUMENTS
```

The frontmatter, the metadata block at the top of the skill's SKILL.md file, gives the argument hint as "<what you want to build>". That same block also marks the skill as not user-invocable, even though the slash usage appears in the body:

```yaml
argument-hint: "<what you want to build>"
user-invocable: false
```